**Claude app time limit for remote MCP servers**

The Claude app gives a tool call to a remote MCP server four minutes in total, on both the web and desktop. This limit covers the full duration of the call rather than the quiet periods within it. Progress updates (formally, progress notifications), which keep a long tool alive in Claude Code, are therefore not enough here. Work that runs longer has to be divided across several tool calls.